New agents added to a self-hosted Claude Managed Agents server in the future can have their sessions reviewed by Claude without any extra step at creation time. The way to get this is to enable risk detection for all agents, which is a recommended practice precisely because later agents are then picked up automatically.